A team that wants to do more with Claude may need a link to its existing tools, finished software built on Claude, or outside help with a rollout. Those three needs match the verbs add, buy and scale, which Anthropic uses to arrange the Claude Marketplace at claude.com/marketplace. Its three headings read "Add plugins," "Buy agents and products" and "Scale with service partners."